Greta shares a workspace with several other teams, and she wants one agent's model requests served from the US. Her current approach is a note asking the administrators to leave the workspace default alone. Claude Managed Agents has a firmer tool: an inference geography pin, set on the agent itself. It is meant for cases where compliance requires model requests to be served from a specific geography, and it removes the dependence on the workspace default. In the Python SDK, `model` becomes a dict with `id` and `inference_geo`:

```python
from anthropic import Anthropic

client = Anthropic()
agent = client.beta.agents.create(
    name="residency-pinned agent",
    model={"id": "claude-sonnet-5-5", "inference_geo": "us"},
    system="You navigate GitHub repositories on behalf of the logged-in user.",
)
```

The accepted values are `"global"` and `"us"`. The choice is bounded by the workspace's `allowed_inference_geos`, so Greta's pin to `"us"` is valid only while that allowlist includes it.